**I'm new to this and mostly care about my website, less about ads. Can Hermoso Ads Reporting tell me where my visitors come from and what they searched for?**

It can, through the component named `site-analytics`. Part of Hermoso AI's Hermoso Ads Reporting plugin for Claude, it reads your website analytics with Hermoso from three places. Google Analytics 4 supplies traffic and conversions, broken down by source, campaign and landing page. Google Search Console supplies queries and pages. Keyword Planner supplies search data. The plugin only reads this information, and you will need a Hermoso account, which is free to start.